**Q: I want to write my own Claude Code plugin for my team. Is there official help for that, or am I starting from a blank folder?**

There is an official plugin for this job, called plugin-dev. It is meant for building Claude Code plugins, and it provides skills for creating skills, hooks, commands and agents. Those are the same four kinds of component that a plugin collects, so plugin-dev covers each part you might write. The claude-automation-recommender skill, from the claude-code-setup plugin in anthropics/claude-plugins-official, maps the codebase signal "Building plugins" to plugin-dev, which makes it that skill's recommendation when your project shows plugin development. Install it with:

```bash
/plugin install plugin-dev
```